**Can I keep automatic threshold compaction as a safety net and also trigger compaction by hand on the same tool runner?**

No. Pick one kind per runner. The Claude SDK tool runner (beta) offers compaction at a token threshold, where the API summarizes the conversation once it reaches a certain size, and compaction on demand, where you call a helper such as Python's `compact_before_next_turn()`.

The threshold kind is switched on by a `compact_20260112` entry in the `edits` array of `context_management`. As long as that entry is present, the runner can't compact on demand. For a runner whose timing you want to control, leave the entry out. For a runner that should summarize on reaching a threshold, include it and skip the helper.